**Pointing Claude at a search service built in-house**

Dmitri's platform team at a logistics company built its own search backend and has no account with Brave, Tavily or Exa. He wants Claude Desktop on 3P (third-party) to send staff searches to that backend.

The bundled web search connector supports this. In the `managedMcpServers` configuration key, Dmitri adds a `websearch` entry, sets `provider` to `custom`, and puts the backend's address in `customUrl`:

```json
{
  "name": "internal-search",
  "server": "websearch",
  "provider": "custom",
  "customUrl": "https://search.example.com/query"
}
```

The address must be a POST endpoint that accepts `{q}` JSON and returns a `results[]` array, so Dmitri checks that his backend takes and returns those shapes. The `customUrl` field is used only when `provider` is `custom`, so filling it in on a `brave`, `tavily` or `exa` entry does not redirect anything. The `custom` provider is also the only one that does not need an auth header.